`ZoomMtgEmbedded` is the name under which Zoom Meeting SDK Component View is imported in JavaScript, from `@zoom/meetingsdk/embedded`. Its `createClient()` method returns the client that later initializes the view and joins the meeting. The "Custom Meeting UI (Web)" guide in the Zoom plugin for Claude opens its example with these two lines:

```javascript
import ZoomMtgEmbedded from '@zoom/meetingsdk/embedded';

const client = ZoomMtgEmbedded.createClient();
```